Small business owners shift real budget according to the growth report Claude gives them, which means an error that sounds reasonable can cost actual money. To guard against that, Anthropic wrote a list of failure modes that lead to confidently wrong growth advice. The list is the gotchas reference file of the growth-pulse skill, part of the small-business plugin in the anthropics/knowledge-work-plugins repository on GitHub.